The `client_secret` field belongs in the request body when a confidential client for signing in with Claude (beta) authenticates with a secret created in the Claude Console. It stands in for two fields that a signed-JWT request carries, `client_assertion_type` and `client_assertion`, so a secret-based request leaves those out. Sending the secret through HTTP Basic authentication isn't supported.